A review of bucket settings in your Google Cloud project may turn up a customer-owned storage bucket for Enterprise Frontier Safeguards (beta) with several options disabled. Leave them that way, since altering the setup may cost you data or cut off Anthropic's access. The options that need to stay off are these:

- Requester Pays
- A default hold
- Object retention
- A retention policy
- Soft delete